**`TemplateVersion`, `KeyArn` and nine neighboring outputs**

`TemplateVersion` is the last of eleven Terraform outputs in the Amazon S3 setup file for Enterprise Frontier Safeguards (EFS) on Claude Platform, and it reports the version of the file. `KeyArn` gives the KMS key that encrypts the bucket, `BucketName` the bucket, and `BucketRegion` the region of bucket and key. The remaining seven hold role ARNs: `IngestRoleArn`, `ReadRoleArn`, `MaintenanceRoleArn`, `MediaErasureRoleArn`, `VerifyRoleArn`, `TranscriptsRoleArn` and `ReviewRoleArn`. The published Terraform copy exists for review, and a customer runs only the file from the **Connect storage** dialog box.

```hcl
output "TemplateVersion" {
  description = "The version of this file."
  value       = local.template_version
}
```